**Limiting what BigQuery jobs from proxied sessions can touch**

Three measures restrict BigQuery use by Claude Code sessions that rely on a Google Cloud service account key behind the self-hosted Agent Proxy, a public beta. Withhold job-creating roles, BigQuery Job User among them, when sessions have no need for jobs or queries. Scope the account's access to individual datasets and buckets, and add write access only for places sessions have to write. Finally, remember that a read-only role like BigQuery Data Viewer still permits exports. To contain exports and writes that leave your projects, set up VPC Service Controls.